**Q: Hi all! I'm building a research helper on the Claude API that searches, reads, searches again, and so on. Is there some setting that tells Claude roughly how much to spend on the job overall, not call by call?**

What you're describing is a task budget. It hands Claude a target for the turn, and a turn includes the whole tool loop: the first request, every follow-up request that carries tool results, and the final full response. Your search-read-search sequence is one such turn. `max_tokens` works at a smaller scale. It governs each request individually, so it can't stand in for a turn-wide number. Keep the wording in mind when you design around it: the task budget is a target that Claude receives for the turn.